**Q: I assume Freedom Forever's bottleneck is the Claude agent's decision-making. Is that how its product lead sees it?**

Rob Richardson, VP of Product at the solar installer Freedom Forever, placed the bottleneck elsewhere. In Anthropic's case study he said: "The limitations are on us building more tools and capabilities, not the agent's ability to orchestrate and make decisions." He described the main limitation as opening up more workflows and going deep enough on each to remove substantial load from teams. Richardson called installation timelines the company's most important metric and said "we've never had faster timelines and better quality," adding, "I know Claude and our agent system is affecting that." That system runs on Claude Agent SDK.